**Which token Claude Code presents to an LLM gateway**

A developer signed in with a company account on Claude Code v2.1.347 or later authenticates to the LLM gateway with an ID token, carried in the `Authorization: Bearer` header. Some gateways need an access token in its place. In that case the gateway should be set to look for the audience assigned to it, and the administrator extends the sign-in setting `inferenceIdpOidc` with two more fields, `bearerTokenType` and `scopes`.